Anthropic's guide "The AI investment firm" describes engineering and data teams as the groups at an investment firm that work with Claude more than any other team. These teams build the systems that the agents of other teams depend on. The guide identifies two parts to their work with Claude: they write code with it, and they rebuild the firm's systems and data so that agents can work with those systems and data too.